**Model lifetimes on Claude Models on Google Cloud (Anthropic managed)**

Every Messages API call names a model by its ID, and that ID is a dependency with a limited life. Anthropic retires older Claude models on a regular basis as it launches safer and more capable ones. An application on Claude Models on Google Cloud (Anthropic managed), the Claude API that Anthropic runs and customers reach through a Google Cloud project, should therefore expect to change its model ID at some point.

The reference for this planning is the model deprecations page, https://platform.claude.com/docs/en/about-claude/model-deprecations. It lists all API deprecations, and it gives recommended replacements alongside them. A developer can use it to answer two questions: whether a model in use has been deprecated, and which model Anthropic recommends in its place.

A change in ID format is a different matter from a deprecation. Teams that migrate from Claude Models on Google Cloud (Google managed) and use a model earlier than Claude 4.6 must replace the `@` before the snapshot date with a hyphen, so `claude-haiku-4-5@20251001` becomes `claude-haiku-4-5-20251001`. That edit only adapts the ID to the Anthropic-managed offering. To learn whether a model is deprecated, check the deprecations page.

Some questions about a model remain after reading the list. Those go to Anthropic Support, which handles Claude itself, models included. Instructions for reaching it are at https://support.claude.com/en/articles/9015913-how-to-get-support. The fact that the service is purchased and accessed through Google Cloud doesn't move model questions to Google's support team.